**Q: Code review question. A colleague submitted the async tools tutorial client for Claude Managed Agents (Python, beta) as our general-purpose session handler. It looks complete to me. Is it general?**

It isn't, because it was written for a narrow case with three assumptions. The agent calls the `deploy` custom tool once. There is no budget. And `deploy` is the only call that ever waits on the client.

You can see the last assumption in the event loop, whose tool branch matches a single name:

```python
case "agent.custom_tool_use" if event.name == "deploy":
```

A call to any other custom tool has no branch that runs it or returns a result, and a call stays open until it has one. Check your agent against all three assumptions before approving the change. Managed Agents uses the beta header `managed-agents-2026-04-01`.